**If nothing in my vault lines up with the MCP server's address, I get a 400 at session creation, correct?**

No. Claude Managed Agents (beta) creates the session anyway. It looks for a vault credential whose `mcp_server_url` refers to the same server as the `url` in the agent's `mcp_servers` entry, and when none does, it tries the MCP (Model Context Protocol) connection with no authentication at all.

Suppose the credential is registered for `https://eu.example.com/mcp` and the agent declares `https://us.example.com/mcp`. The subdomains differ, so the credential goes unused. If that server requires authentication, the session emits a `session.error` event of type `mcp_authentication_failed_error`. When you see that error with a secret you trust, compare the two URLs before rotating anything.